**`disableSideloadFlags`**

`disableSideloadFlags` makes Claude Code reject the CLI flags that sideload plugins, subagents, and MCP servers. It has `Managed` scope and can go only in the settings an organization deploys. A related managed key, `allowedMcpConfigFlagServers`, lets an app such as Xcode pass an MCP server to Claude Code while `disableSideloadFlags` is on.